**Organization and built-in plugins in sec-default's two runs**

The sec-default mod in Claude Code may evaluate `tool.check` twice: once as the chain stands and once with the user tier of a person's plugins left out. An organization's plugin, in the prepend or append tier, or a built-in plugin takes part in both runs. If it allows over a deny rule, its answer therefore stands. A prepended plugin that loosens the verdict is itself what brings the second run about, so its hooks run twice on such a call.